A bookstore chain expects to reorganize its Google Cloud projects next year, and the developer of its internal reorder-suggestion tool asks how carefully today's storage choice has to be made.

Carefully, when the storage is for Enterprise Frontier Safeguards (EFS, in beta) on Claude Models on Google Cloud (Anthropic managed). Customer-owned storage on Google Cloud Storage calls for a new bucket that serves this Anthropic organization alone; an organization that already has such a bucket can use that one. Create and test the bucket before turning on EFS for a workspace.

As soon as a workspace uses the bucket, the bucket is tied to the organization, and the tie should be treated as permanent. Its storage destination can't be deleted. If the chain later wants a different bucket, it asks its Anthropic account team before moving.